The QuickDesign UGC video pipeline, the QuickDesign skill's method for multi-segment talking-avatar videos made with Seedance 2.0 reference-to-video, limits what may differ from one segment to the next. Only the angle, the framing or the facial expression is allowed to change. Wardrobe, setting and lighting must stay the same, since the pipeline document says that changing anything else breaks visual continuity.